**Q: I'm browsing the Claude for Manufacturing plugin and found a file called `shared/approval-gates.md`. What is it for, and does it apply to just one skill?**

It applies across the whole plugin, and every skill that has a gate follows it. Claude for Manufacturing is published in the GitHub repository anthropics/claude-plugins-official, and a gate there is a point where work pauses for the user's approval. The plugin's basic rule is that nothing is applied, sent, written or published without a yes. `shared/approval-gates.md` sets out how far such a yes reaches, meaning what it covers and what it leaves unapproved. In its own words, the file "says where the edge is."